**ARR bridge in Anthropic's unit-economics skill: what are the lines?**

In the unit-economics skill, part of the private-equity plugin in the anthropics/financial-services GitHub repository, the bridge is written as "Beginning ARR → New → Expansion → Contraction → Churn → Ending ARR". ARR is annual recurring revenue, and the four middle items are the movements that connect the opening figure to the closing one. The skill adds a caution for anyone working with ARR figures: Claude is told to differentiate between contracted ARR and actual recognized revenue. The finished bridge goes into the Excel workbook that the skill produces, alongside the cohort matrix and the unit economics dashboard.